Every afternoon, a freelance web developer named Kofi watched Claude Code commit his work and then ask whether to push it. He had already told it to remember that the answer was always yes, so he kept typing the same confirmation.

Kofi's standing instruction belongs to auto memory in Claude Code. Version 2.1.345 (December 10, 2026) changed auto memory so that Claude can again act on a go-ahead that the user asked it to remember, without asking each time. "Always push after you commit" is exactly this kind of go-ahead. The change covers a permission that the user asked Claude to remember, so Kofi should phrase it that way, for example: "Remember this: always push after you commit." He needs 2.1.345 or later, which `claude --version` confirms.